Claude's voice mode has set fixes for two listening problems. If Claude isn't recognizing your voice correctly, find a reasonably quiet place or use push-to-talk (holding a button while you speak), confirm that your device's microphone permissions are enabled for Claude, and speak clearly at a normal pace. If Claude keeps interrupting you, pause less between thoughts, switch to push-to-talk for more control over when it listens, or move somewhere quieter, since background noise can cause false interruptions.